Lucía maintains a recipe-tagging service that calls Claude Haiku 5.5 through the Claude API with upfront reasoning switched off. It ran cleanly until she raised the effort to `xhigh` for a batch of messy imports, at which point the requests returned errors.

The combination is the cause. On the Claude API, thinking (Claude's reasoning before it responds) can be turned off for Claude Haiku 5.5 and Claude Opus 5 at effort levels `high` and below. Attempting to disable thinking at `xhigh` or `max` effort returns an error on those two models. Lucía therefore has two fixes: keep thinking off and set effort to `high` or lower, or keep `xhigh` and stop disabling thinking. This option belongs to the API only, since in the Claude app thinking cannot be turned off for Haiku 5.5 or Opus 5.